`role_digest` is the 20-character string inside each IAM role name that the Terraform file creates for a Claude Enterprise Frontier Safeguards (EFS) S3 bucket. It is made from `organization_id`, `user_profile_id` and `bucket_name`. Changing either ID stops a later apply; forcing it replaces the roles, and once "Test setup" has passed, Anthropic then can't reach the bucket. Reapply with the same region and values. The exceptions are `review_expiry_days`, and `transcripts_expiry_days` when Anthropic gives another number. Apart from that, leave the bucket configuration, bucket policy, key policy, roles and role policies unedited.